**Tests complete while Claude is still generating**

Timing doesn't always line up. Your `run_tests` tool, answered earlier with a running result, finishes while your application is waiting for the Claude Messages API to return a response. Store the outcome for the moment. Once that response has arrived, build the next message and put the stored `tool_result` block in it, using the original call's `tool_use_id`. Under the async tools feature, that is the prescribed handling for a late result that is ready during an in-flight request.